Files from a run that went wrong stay on disk for 7 days after the last turn when self-hosted Claude Managed Agents is deployed on Docker Compose, and archiving does not shorten that period for a session ended by a failure. Other sessions are cleaned up much sooner: within about 2 hours after deletion, or within about 1 hour after archiving. In each case the stack removes the session's whole `/workspace` volume and all files in it.